Someone on a robotics team follows the quickstart to test a log-parsing agent on a new cluster. The copied steps name an environment called `compose-sandbox`, and the engineer also wants proof that commands really run in a pod of their own.

On a Kubernetes install of self-hosted Claude Managed Agents, the Helm charts create an environment named `default`. Use that name in place of `compose-sandbox` when starting the session. Then ask the agent to run `hostname`; it replies with the hostname of the pod that ran the command. Compare it with this list:

```bash
kubectl -n cma get pods
```

A pod of that name appears beside the dispatcher's, the dispatcher being the component that gives each session its sandbox pod. By default, the sandbox pod goes away about 5 minutes after the agent's turn ends. If it's missing after a coffee break, ask the agent to run `hostname` again.